An engineering lead has just finished a technical discussion with Claude about moving a service to a new queue, and his team needs a plan they can follow, with the drawings placed next to the text. The Whimsical plugin's listing in the Claude marketplace names this use case: turning a technical discussion into an implementation plan with diagrams embedded directly in the document. He can ask Claude, with the plugin connected, to produce that plan as a Whimsical doc. The same listing names two other uses that could help him at other stages. Brainstorming with sticky notes suits the early gathering of options, and mapping team processes suits showing how work passes between people.